Learners in a language app paste a foreign-language article link and see the original text beside Claude's streamed explanation. To fill the left pane, the app currently downloads the page a second time with its own code.

The text is already in the stream. When the Messages API web fetch tool retrieves a page, the result arrives in a `content_block_start` event as a `web_fetch_tool_result` block:

```sse
event: content_block_start
data: {"type": "content_block_start", "index": 2, "content_block": {"type": "web_fetch_tool_result", "tool_use_id": "srvtoolu_xyz789", "content": {"type": "web_fetch_result", "url": "https://example.com/article", "content": {"type": "document", "source": {"type": "text", "media_type": "text/plain", "data": "Article content..."}}}}}
```

Its `tool_use_id` equals the `id` of the earlier `server_tool_use` block that requested the fetch, which pairs result with call. Inside, a `web_fetch_result` holds the `url` and a `document` block. For this `text/plain` source, the app reads the article from `data`. PDFs come back as base64-encoded data instead, so check the source's `type` first.